**The `**Active side:**` marker and `--side` runs in commercial-legal**

`**Active side:**` is a marker under `## Playbook` in the practice profile of the commercial-legal plugin from Anthropic's claude-for-legal repository. After a cold-start-interview run with `--side`, the skill has Claude set it to `sales` or `purchasing` when only one side was built, and to `both` when both sides are populated. During that run an already populated other side is to be left untouched. If neither side was populated, the requested one is built and the other remains a placeholder pointer until `--side <other>` is run.

```
/commercial-legal:cold-start-interview --side sales
```